Halfway through configuring a new assistant, a copyright lawyer gets called into a client meeting and fears losing her answers. The cold-start interview of the ip-legal plugin, part of Anthropic's claude-for-legal repository, can be interrupted: she says "pause", "stop" or "let me come back to this", an option the skill tells Claude to announce up front. Claude is then instructed to write a partial configuration to `~/.claude/plugins/config/claude-for-legal/ip-legal/CLAUDE.md`, with this comment at the top:

```
<!-- SETUP PAUSED AT: [section name] — run /ip-legal:cold-start-interview to resume -->
```

Fields she has not yet answered receive `[PENDING]` markers, which the skill keeps distinct from `[PLACEHOLDER]`. Running `/ip-legal:cold-start-interview` later picks up from the saved point.